**Can Code Review spot bugs that were already in the codebase, or only ones the PR introduces? An example from outside Anthropic would help.**

Anthropic has reported a case of it finding an older bug. During early access to Claude Code's Code Review, the tool reviewed a ZFS encryption refactor in TrueNAS's open-source middleware and surfaced a pre-existing bug in adjacent code. The bug was a type mismatch that was silently wiping the encryption key cache on every sync. Anthropic's March 2026 account describes it as a latent issue in code the pull request happened to touch, the kind of thing a human reviewer scanning the changeset wouldn't immediately go looking for.